**Some of our Macs seem slow to restart for Claude Desktop updates when the keychain is locked. Will a locked keychain hold off an update forever, even with enforcement configured?**

No on both counts. Claude Desktop v5.11492.0 (2026-11-12) changed automatic restarts for updates on macOS to wait while the keychain is locked, but the wait is capped at 72 hours. It also doesn't touch enforced restarts: a restart timed by `autoUpdaterEnforcementHours` or by `installedUpdateEnforcementHours` is not delayed by a locked keychain. The slowness that you noticed therefore fits the ordinary automatic restart, while a restart scheduled through either of those two settings keeps to its own timing.